**Q: How do I mark a prompt-cache breakpoint in my Claude API tool list? Does it work for browser use too?**

Add the `cache_control` property to a tool definition, and the prompt-cache breakpoint is set at that definition. Every tool type supports the property, although a tool with `defer_loading: true` can't carry it.

Placement matters for the two client toolsets, `computer_toolset_20260801` and `browser_toolset_20260801`. A toolset is a single `tools` entry that declares a fixed group of member tools, which you adjust through `configs`. There, `cache_control` belongs on the toolset entry itself and never inside a member's `configs` value:

```json
{
  "type": "browser_toolset_20260801",
  "configs": {
    "javascript_exec": { "enabled": true }
  },
  "cache_control": { "type": "ephemeral" }
}
```

Leave `cache_control` off a toolset entry whose members are deferred.